An IT administrator at a small design agency has already updated the Claude Code VS Code extension on a colleague's laptop to v2.1.309 or later and run **Developer: Reload Window**. The chat panel still refuses to load, and he was about to send a phone photo of the empty panel to a forum.

The extension's log is the thing to send. He opens the Command Palette (`Cmd+Shift+P` on Mac, `Ctrl+Shift+P` on Windows and Linux), runs **Claude Code: Show Logs**, and copies the log.

The report goes to the Claude Code issue tracker at https://github.com/anthropics/claude-code/issues. That tracker is public, so he reads through the copied log first and removes anything private from it. Only the cleaned log goes into the issue.